**Worked example: one afternoon and two weeks of detection work**

Suppose a security team has been told to "improve detection." Anthropic's post "Preparing your security program for AI-accelerated offense" says a general goal of that kind is less useful than knowing which attacker techniques the team can detect and which it cannot. Here is how the team could apply two of the post's practical tips.

**The afternoon.** The team adopts MITRE ATT&CK as its frame. ATT&CK is a standard vocabulary of attacker techniques, and most detection tools already use it. The team then turns to Atomic Red Team, an open-source library of small, safe tests mapped to ATT&CK techniques. It runs a handful of the tests and checks which ones its existing logging actually detected. Anthropic describes this as a one-afternoon exercise whose product is a concrete coverage map. When deciding which gaps to close first, the team follows the post's priority: coverage for lateral movement and credential access.

**The two weeks.** Separately, the team picks one noisy alert rule with a known-high false positive rate. It wires a frontier model into that rule's alert stream, grants read-only access to the underlying data, and has the model produce a structured disposition each time the rule fires. For two weeks the team measures how often the model agrees with a human reviewer.

**The decision.** If the agreement rate is tolerable, the team adds the next rule. It does not try to automate the entire queue in one move, which Anthropic says is not worth trying.